# How to fetch one project's details with the Claude Compliance API

The Claude Compliance API has a "Get project details" endpoint that returns detailed information for a single project: `GET /v1/compliance/apps/projects/{project_id}`.

**Step 1: Get the project ID.** The only path parameter, `project_id`, is a string. Take it from the Compliance API's projects list endpoint and pass it in the form that the list returned it. A typical value looks like `claude_proj_abc123`.

**Step 2: Set the headers.** The endpoint takes an `anthropic-version` string header and an optional `x-api-key` header. The request below authenticates by sending the compliance API key as a Bearer token in the `Authorization` header.

**Step 3: Send the request.**

```bash
curl https://api.anthropic.com/v1/compliance/apps/projects/$PROJECT_ID \
    -H 'anthropic-version: 2026-10-21' \
    -H "Authorization: Bearer $ANTHROPIC_COMPLIANCE_API_KEY"
```

Here `$PROJECT_ID` holds the ID from step 1, and `$ANTHROPIC_COMPLIANCE_API_KEY` holds the compliance API key.

**Step 4: Read what the project is about.** A successful call returns status 200 with a JSON object. Four of its fields describe the project in human terms:

- `name` is the project's name, such as "Q3 Product Launch".
- `description` is the project's description, such as "Planning and research for the Q3 launch".
- `instructions` holds the project's custom instructions, or prompt, such as "Focus on concise, actionable answers."
- `href` is a URL for viewing the project in claude.ai.

The first three are strings. The `href` field is a string or null, so a script that prints a link needs a branch for projects that come back without one.